**Why `hookEventName` matters in Python Agent SDK hook output**

Different hook events accept different output fields. In the Claude Agent SDK for Python, `permissionDecision` is valid when `hookEventName` is `"PreToolUse"`, whereas `updatedToolOutput` is valid when it is `"PostToolUse"`. A callback places these event-specific fields in a nested dictionary under `hookSpecificOutput`, and `hookEventName` selects which `TypedDict` applies. The discriminated union of all those types is `HookSpecificOutput`.

```python
return {
    "hookSpecificOutput": {
        "hookEventName": "PreToolUse",
        "permissionDecision": "deny",
        "permissionDecisionReason": "Dangerous command blocked",
    }
}
```